**I heard Asana's own staff use Claude as their main AI tool. True? And what do they actually do with it day to day?**

Yes. As of Anthropic's September 29, 2026 article on Asana, Claude is the default AI tool for Asana employees, and it is connected to the platforms they work in, including Google Drive, Slack, and Asana itself. Arnab Bose, Asana's Chief Product Officer, described how a person makes sense of the day by starting from unstructured data: an idea, a conversation in Slack, a meeting recording in Zoom, a Databricks report, or information from Google Docs. In his words, "They talk it through with Claude, and then they can pump all of that into the structure that Asana provides with projects and tasks."